**Is the /23 rule redundant?**

While tidying a firewall, an administrator may notice that every address in `160.79.104.0/23` also falls within `160.79.104.0/21` and consider deleting the narrower entry. That would be a mistake when one entry lets the network connect out to the Claude API and the other admits requests from Anthropic, since neither direction's rule covers the opposite one. The `/23` is an Anthropic inbound range and the `/21` is an Anthropic outbound range, and their overlap is by design.